**Fullscreen mode URL opening in Claude Code**

Fullscreen mode in Claude Code changed how it opens URLs in version 2.1.181, released June 17, 2026. Opening a link began to require a modifier key held during the click: Cmd+click on macOS, or Ctrl+click. The change made fullscreen mode match the way native terminals behave when a URL is clicked.